A keyword that is missing from a code chunk can still match if it appears in the context generated for that chunk. The Claude Cookbook's September 13, 2024 contextual retrieval guide calls this Contextual BM25 and achieves it in Python with an Elasticsearch query that names both fields:

```python
{"multi_match": {"query": query, "fields": ["content", "contextualized_content"]}}
```

Before querying, the index is refreshed. The result size `k` is 20 unless the caller changes it, and every hit comes back with `score`, `content`, `contextualized_content`, `doc_id` and `original_index`. This logic is the `search` method of `ElasticsearchBM25`.